The job of `BetaToolRunner` in the Anthropic C# SDK is to run tool execution loops automatically for programs that use the Claude API. It is a beta helper, and it becomes available with this directive:

```csharp
using Anthropic.Helpers.Beta; // BetaToolRunner
```

The runner is not a separate tool API. Tool use in the C# SDK is supported via the Messages API, and `BetaToolRunner` is the helper that automates the execution loop. The same namespace also holds the SDK's other beta helper utilities.